Before pasting an OAuth client secret into the MCP Inspector on a borrowed workstation, Diego wants to know where it will end up. He doesn't have to search the disk, because the Inspector reports its active secret store in two places.

In the terminal, stderr carries a warning when the store is selected if the Inspector fell back from the OS keychain, and another if the secrets file is unencrypted, loosely permissioned or unreadable. Both warnings end with a link to the Inspector's secret storage guide. The web client's startup banner also shows a `Secrets:` line on every run.

In the web client, a footer in the **Client Settings**, **Server Settings** and **Add / Edit / Clone server** dialogs names the store. That footer turns into a warning when the store is memory-only, unencrypted, loosely permissioned or unreadable.